**I'm filling a dropdown of Claude models and guessed the strings from a pattern, so Haiku 4.5 became `claude-haiku-4-5`. Can someone give me the exact values?**

Copy the IDs rather than deriving them, because the listed ID for Claude Haiku 4.5 ends in a date. These are the values for the `model` field on the Claude API:

| Model | ID | Generation |
| --- | --- | --- |
| Claude Opus 5.6 | `claude-opus-5-6` | Current |
| Claude Fable 5.2 | `claude-fable-5-2` | Current |
| Claude Sonnet 5.6 | `claude-sonnet-5-6` | Current |
| Claude Haiku 5.5 | `claude-haiku-5-5` | Current |
| Claude Opus 5.5 | `claude-opus-5-5` | Previous |
| Claude Sonnet 5.5 | `claude-sonnet-5-5` | Previous |
| Claude Haiku 4.5 | `claude-haiku-4-5-20251001` | Previous |

Watch the 5.5 names: Haiku 5.5 is the current Haiku, while Opus 5.5 and Sonnet 5.5 are previous models.